**What does "Needs input" mean in the agent view?**

*I monitor my Claude Code sessions with `claude agents --json`. I remember sessions sitting on "Working" when they were really stuck behind a prompt. Can I trust the status now?*

For three kinds of prompt, the status was corrected. Claude Code 2.1.212 (July 17, 2026) changed both the agent view and `claude agents --json` so that sessions waiting on a sandbox prompt, an MCP-input prompt, or a managed-settings prompt show as "Needs input". Before that release they showed as "Working", which matches what you remember.

```
claude agents --json
```

On 2.1.212 or later, watch for "Needs input" to spot sessions that are held up by one of those prompts and waiting for an answer.